**Decision guide: agent selection or the daily limit?**

Two things restrain what risk detection spends in self-hosted Claude Managed Agents. Risk detection reviews agent sessions in checks, and after its first check it runs one daily, covering the sessions that are new or have changed since the last check. The two controls act on that work in different ways.

| Control | What it does |
|---|---|
| Agent selection | An administrator selects fewer agents to review |
| Daily limit | Checks stop at $2,000 USD of spend per day, at list prices |

**Daily cost is far below $2,000 but higher than you want.** The limit will not help, since checks stop only when spend reaches it. Have an administrator narrow the set of agents under review.

**You need a worst-case figure for one day.** Use the daily limit: $2,000 USD, counted at list prices. State the price basis whenever you quote the number.

**A few agents produce most of the session activity.** The daily check picks up new and changed sessions, so those busy agents supply most of what it reviews. An administrator can leave some of them out of the selection. The trade-off is coverage: an agent that is not selected is not reviewed.

**Spend is approaching the limit.** Reaching $2,000 USD stops the checks. Selecting fewer agents lets an administrator decide in advance which agents are reviewed, and it is the control to use for bringing spend back under the limit.